**Q: Checking my reading of the permissions in the Earnings Reviewer template: `note-writer` can write files, but it's cut off from both the data feeds and the raw transcripts. Correct?**

Correct on each count. In the Earnings Reviewer managed-agent template from Anthropic's `anthropics/financial-services` repository, `note-writer` is labelled the Write-holder, the tier that carries the file-writing tools. Its tools are `Read`, `Write` and `Edit`. It has no connectors, so the FactSet and Daloopa connections used by the `model-updater`/Orchestrator tier are not available to it. It also does not touch untrusted documents, which in this template means earnings transcripts and press releases; those go to `transcript-reader` alone. Neither of the other two tiers lists `Write` or `Edit` among its tools.